Reviewing a junior colleague's spreadsheet of counterparty wallets, a financial controller asks where each figure came from and which ones were looked up rather than worked out.

For the "Address details" tab produced by the `tres-export-3rd-party-contacts` skill in the TRES Finance plugin for Claude Code, the answer differs by column:

- `Inflow Txs` and `Outflow Txs` come from the results of `accountTxsSummary`, the GraphQL query behind the "Unidentified Addresses" tab in the TRES UI.
- `Inflow USD` and `Outflow USD` come from that query's fiat values.
- `Total USD` is calculated as the sum of inflow and outflow fiat values.
- `Network` is inferred from the address format, because the API returns no network field.

The controller should treat Network as a best-effort heuristic. An address starting with `0x` (42 characters, hex), for instance, gets only the broad label "EVM".